An engineering manager deciding on her team's defaults wanted to hear from someone outside Anthropic before trusting the Medium effort setting on Claude Opus 5.5. Anthropic's article of November 12, 2026 quotes an early tester, Zimu Li, Member of Technical Staff at Factory: "Claude Opus 5.5 is the first model we'd default to at medium effort. In our testing it matched Opus 5 on high effort, while using 20 to 25% fewer output tokens." Effort is the setting that controls how long the model thinks, and output tokens are the units of text it generates. Li's figure comes from Factory's own testing. It lines up with Anthropic's finding that Opus 5.5 at Medium, its default, matched or beat Opus 5 at High on Anthropic's coding and knowledge-work evaluations.